Volunteers at a food bank ask questions such as "how many kilos came from each donor last quarter?" The tool pastes the full donation spreadsheet into the prompt, and the totals often come back wrong.

A better fit is to upload the CSV through the Files API and give the model the `code_execution_20260120` tool, so the file stays out of the prompt. Anthropic used that setup as the file approach in an August 19, 2026 test of 25 aggregate questions over a 1,862-row CSV, with exact-match grading. When the CSV was placed in context instead, Claude Sonnet 5 answered 6, 7, and 7 of the 25 correctly across three runs, a mean of 26.7%.

The test conditions matter: thinking was disabled, because the in-context approach cannot complete at the default, output was capped at 4,000 tokens, and prompt caching was off.